An inventory of Claude Platform workspaces needs no hand-written pagination in Python. The Anthropic SDK's iterator fetches the next page whenever the current one runs out, so an organization with 35 matching workspaces yields 35 items even at a page size of 10. With Admin API credentials set, for example an Admin API key in `ANTHROPIC_API_KEY`, run:

```python
import anthropic

client = anthropic.Anthropic()

for ws in client.organization.workspaces.list(limit=10, include_archived=False):
    print(ws.id, ws.name)
```

In `client.organization.workspaces.list`, the `limit` argument controls each page and not the total.